**`RoleDigest` and the CloudFormation stack name**

`RoleDigest` has to match the stack's name when you deploy the CloudFormation setup for customer-owned storage under Enterprise Frontier Safeguards (EFS, in beta). If the two differ, the deploy stops at once with an error about `Fn::Select`, and nothing changes. Run the command from the Claude Console's **Connect storage** dialog exactly as shown. One case differs: if you were updating a stack with another name, keep that stack as it is and contact your Anthropic account team.